Steve Klementowski, Cyera's VP of AI, identified the range of AI skill among employees as one of the biggest challenges he thought the company would continue to face in the next few months. Cyera, which gives everyone access to Claude, has reps who had never been in an agentic AI tool alongside highly expert AI engineers. He framed the problem as a question: "how do you let AI fluent employees run while also bringing along the earlier adopters?"